Someone who sends a Claude Code conversation to the background midway through a multi-step job needs Claude's task list to survive the move. Until v2.1.210 the list was dropped; from that release it was carried over to the background session. The same version made the originating conversation easier to spot in agent view (research preview), since its name stayed bold and undimmed even when another row was selected. Both behaviors are tied to backgrounding with the `←` key.